Lacuna Research is a connector listed on the Claude marketplace. Its listing describes it as "Literature search over 2.3M ML and AI papers with full text, author profiles and research directions." Once it is added to Claude, the connector gives Claude a set of tools for searching that body of machine learning and artificial intelligence work, covering the papers themselves, the people who wrote them and the directions of research they belong to.